When the clone of a repository and everything that follows it run on an organization's own runners, the operator configures network boundaries, setup, and push behavior. Claude Code calls this arrangement for cloud sessions a self-hosted environment. The default alternative is Anthropic hosting. There, the repository lands on an Anthropic-managed VM, a configured setup script runs, the environment's access level determines internet access, and Claude works, runs tests, and pushes its branch to GitHub once it reaches a stopping point.